**Why a shorter answer can still pass a RAG evaluation**

One test answer named two ways to supply an API key, the `ANTHROPIC_API_KEY` environment variable and passing the key when initializing the client, but left out that the variable is used "by default". It was still marked correct, since the essentials matched, no contradiction appeared and no critical information was absent. That outcome reflects substance-based grading by the LLM judge, the model that checks generated answers against reference answers in the Claude Cookbook's July 2024 Retrieval Augmented Generation (RAG) guide. Claude 3.5 Sonnet made that call in the recorded run.